An invoice-processing tool uploads files and streams Claude's summaries to a web page. While chasing a bug, the developer turns on the most detailed logging in the Anthropic TypeScript SDK and notices gaps: some requests appear with no body.

```typescript
const client = new Anthropic({
  logLevel: "debug"
});
```

The gaps are expected. At the `'debug'` level, the SDK logs HTTP requests and responses, including headers and most bodies. Three kinds of body are left out:

- File uploads and downloads.
- Streamed responses, except an event that the SDK can't parse.
- Error responses that the SDK retries.

For the invoice tool, this means that the uploaded file contents and the streamed summary text won't be in the SDK's log. An unparseable stream event is the exception and does get logged. If the SDK retries after an error response, the body of that retried response is missing from the log too.